**What's the price gap between the short and long cache lifetime on Opus 5.6?**

*Using the top-level caching field and deciding whether an hour is worth paying for.*

Automatic caching offers two TTLs (time to live, the lifetime of a cache entry). Sending `{"type": "ephemeral"}` gives the default of 5 minutes, with cache writes billed at 1.25 times the base input token price. Adding `"ttl": "1h"` extends the lifetime to one hour and raises writes to 2 times the base price:

```json
{ "cache_control": { "type": "ephemeral", "ttl": "1h" } }
```

Claude Opus 5.6 has a base input price of $4 / MTok, so 5-minute writes cost $5 / MTok and 1-hour writes cost $8 / MTok. The top-level field is not accepted on Amazon Bedrock (`bedrock-runtime`).